**Pre-launch checklist: what a Managed Agents agent may reach and run (C#, beta)**

Go through these four items before an agent built with Claude Managed Agents and the C# SDK does real work.

**1. Networking in the cloud environment.** An environment is where the agent's sessions run. A limited-network configuration looks like this:

```csharp
var environment = await client.Beta.Environments.Create(new()
{
    Name = "my-dev-env",
    Config = new BetaCloudConfigParams { Networking = new BetaLimitedNetworkParams() },
});
```

If `AllowedHosts`, `AllowPackageManagers` or `AllowMcpServers` is set, confirm that the job requires it, and remove it otherwise.

**2. Web fetch and web search.** Both belong to the agent toolset, `BetaManagedAgentsAgentToolset20260401Params`. Unless the task needs the web, its `Configs` list should switch them off:

```csharp
Configs =
[
    new BetaManagedAgentsWebFetchToolConfigParams { Enabled = false },
    new BetaManagedAgentsWebSearchToolConfigParams { Enabled = false },
],
```

**3. An answer for paused calls.** Setting `DefaultConfig = new() { PermissionPolicy = new BetaManagedAgentsAutoPolicy() }` on the toolset selects the `auto` permission policy as its default. With `auto`, a tool call can stop and wait for approval. Check that the loop reading the session's event stream responds to such pauses, either by asking a person or by applying a rule of your own. When nobody is watching the run, the answer should be a denial, and the loop should never allow every paused call.

**4. Custom tools.** A tool that you declare with `BetaManagedAgentsCustomToolParams` runs without approval unless that tool has its own `PermissionPolicy`. List your custom tools, and set `PermissionPolicy` on each one that should not run unreviewed.